**A one-point border around a colored box**

One point equals 12700 EMUs, and that is the border width of the filled rectangle that the Pitch Agent plugin's pitch-deck skill (anthropics/financial-services) shows in its PowerPoint XML patterns. The border is colored separately from the interior. For the interior, `<a:solidFill><a:srgbClr val="E67E22"/></a:solidFill>` sits directly in the shape properties, `<p:spPr>`. A second `<a:solidFill>`, with the darker placeholder color `D35400`, is nested in the element that defines the border and carries the width as `w`, namely `<a:ln>`:

```xml
<a:ln w="12700">
  <a:solidFill>
    <a:srgbClr val="D35400"/>
  </a:solidFill>
</a:ln>
```